**Claude availability in the Middle East**

Claude can be accessed in twelve Middle Eastern locations: Bahrain, Iraq, Israel, Jordan, Kuwait, Lebanon, Oman, Palestine, Qatar, Saudi Arabia, Türkiye (Turkey) and the United Arab Emirates. Each is an entry on Anthropic's list of supported locations for Claude, which the Claude Help Center publishes.